**Organization settings > Connectors: adding a tunneled MCP server**

**Organization settings > Connectors** in claude.ai is where an Owner or Primary Owner adds an MCP server served through a Claude Enterprise MCP tunnel. Give the Owner the connector URL, the authentication settings to choose, and any OAuth client ID. The Owner clicks **Add** or **Add connector**, selects the custom connector option, and picks **Web** if asked for a type. After entering the URL, name, and authentication settings, the Owner leaves **Tunnel OAuth configuration** off in this standard flow and clicks **Add**. A tool call then confirms that the route works.